**I assumed `version` on a Claude Code npm plugin source had to be an exact number like 2.0.0, and that it's mandatory. True?**

Neither is true. In a Claude Code marketplace's `marketplace.json`, the `version` field of an `npm` plugin source accepts an exact version, a semver range such as `^2.0.0`, or a dist-tag. You can also leave it out, and Claude Code then fetches `latest`.

The field is used only when `package` is a package name with no version appended. If you write `@<SCOPE>/<NAME>@2.0.0` in `package`, the version is already part of that value and `version` isn't used. This source uses a plain name with a range:

```json
{
  "source": "npm",
  "package": "@<SCOPE>/<NAME>",
  "version": "^2.0.0"
}
```